**Q: We record nearly every meeting in Granola. How does the Brand Voice plugin narrow that down to the ones that matter for brand?**

Tribe AI's Brand Voice plugin for Claude Cowork handles this in its discover-brand skill. For Granola, the AI notepad for meetings, the skill queries for meetings related to "brand", "positioning" and "messaging". It also looks for customer-facing calls, strategy sessions and brand planning meetings, and meetings with key stakeholders such as marketing leads or executives. Recurring series are another target, weekly brand syncs being one example. When both Granola and Gong are available, the skill cross-references Granola meeting notes with Gong's sales call transcripts.